**Q: Which API do I call to have Claude keep revising until a rubric passes, and is it limited to certain models?**

That feature is called outcomes, and you use it through the Managed Agents API. The API has beta status, and outcomes work on all of the models it supports. Examples include `claude-fable-5-2`, `claude-opus-5-6`, `claude-sonnet-5-6` and `claude-haiku-4-5-20251001`.

To begin, send a `user.define_outcome` event to a Managed Agents session:

```json
{
  "type": "user.define_outcome",
  "description": "Build a DCF model for Costco in .xlsx",
  "rubric": { "type": "file", "file_id": "file_01..." },
  "max_iterations": 5
}
```

A grader then evaluates the agent's artifact against the rubric, a markdown document of scoring criteria, and its feedback goes back to the agent for the next iteration.